AI coding agents that work with Evidence.dev can draw on a set of unofficial Agent Skills published as a Claude marketplace plugin. The maker is Devkind, and the marketplace shows the entry as "Anthropic verified" while also calling the skills unofficial. Anyone looking for it in the marketplace will find it under the name Evidence Skills by Devkind.